**Choosing a model when a linked customer is billed**

A developer picking a model for requests billed to a customer's Claude organization has five families to draw from. The Haiku options are `claude-haiku-4-5-20251001` and `claude-haiku-5-5`. For Sonnet there are `claude-sonnet-4-6`, `claude-sonnet-5`, `claude-sonnet-5-5` and `claude-sonnet-5-6`. Opus covers `claude-opus-4-5-20251101`, `claude-opus-4-6`, `claude-opus-4-7`, `claude-opus-4-8`, `claude-opus-5`, `claude-opus-5-5` and `claude-opus-5-6`. Mythos offers `claude-mythos-preview`, `claude-mythos-5`, `claude-mythos-5-1` and `claude-mythos-5-2`, while Fable has `claude-fable-5`, `claude-fable-5-1` and `claude-fable-5-2`. Together these make up the supported models for Claude Platform linked billing, which is in beta on the Claude API.